**My Claude Startups application was still in review when the cohort filled up. I assume it's still being considered?**

No, it isn't. When the current cohort of Claude Startups, Anthropic's program for early-stage founders, became full, Anthropic was unable to move forward with the applications that were still in review. The company says it has emailed everyone affected, so that message should be in your inbox. Anthropic explains that it didn't have space for more members in this cohort, and it encourages affected applicants to apply when applications open for the next one. The Claude Startup newsletter is where that opening will be announced.